**`analyze-spreadsheets`, `spreadsheet-analysis` or `analyzing-spreadsheets`: which one for my Agent Skill?**

All three are allowed, and the last is the suggested style. `analyzing-spreadsheets` uses the gerund form, a verb plus -ing, which clearly describes the activity or capability that the Skill provides. `processing-pdfs` is another name in that form.

The other two are acceptable alternatives. `spreadsheet-analysis` is a noun phrase, as is `pdf-processing`. `analyze-spreadsheets` is action-oriented, like `process-pdfs`. If you're starting fresh, consider the gerund. If you already have a collection of Skills, match the pattern it uses, since inconsistent naming within a collection is something to avoid.